# Retention clocks in the Claude Messages API: a lookup table

Each feature below holds something after a request. What it holds, and for how long, explains its rating for zero data retention (ZDR, meaning Legacy ZDR and the beta EFS ZDR, whose ratings cover `api.anthropic.com` only) and for HIPAA readiness.

| Feature | What is held | Duration | ZDR | HIPAA |
| --- | --- | --- | --- | --- |
| Prompt caching | KV cache representations and cryptographic hashes, in memory | The cache TTL (time to live), then promptly deleted | Yes | Yes |
| Cache diagnostics (`diagnostics`) | Fingerprint of cryptographic hashes and token-count estimates | Briefly, for comparison against the next request | Yes (qualified) | No |
| Structured outputs and strict tool use (`strict: true`) | The JSON schema only | Up to 24 hours since last use | Yes (qualified) | Yes |
| Programmatic tool calling (`code_execution` tool) | Code execution container data | Up to 30 days | No | No |
| Files API (`/v1/files`) | Files | Until explicit deletion or configured expiration | No | No |

The first three features store neither your prompts nor Claude's outputs. "Yes (qualified)" marks a feature that briefly keeps a bounded technical artifact in order to function.

Two warnings accompany the table. Because the schema is the cached item, protected health information (PHI) must stay out of JSON schema definitions, and that includes strict tool use, which runs on the same grammar pipeline. PDF support in `/v1/messages` is eligible for both arrangements, but its HIPAA eligibility holds only for PDFs sent inline, not for PDFs supplied through the Files API.

For Legacy ZDR, "Yes" extends to a Covered Model, which otherwise requires 30-day retention, only when your organization qualifies to use that model under the arrangement.